A production deployment checklist can be shown whenever a user's prompt contains the words "deploy to production". With Anthropic's hookify plugin, this takes a substring check on the `user_prompt` field using the `contains` operator, and the example checklist asks whether tests are passing, the team has reviewed and monitoring is ready. Matching on what the user submits is the job of the `prompt` event, which the writing-hookify-rules skill marks as advanced.

```yaml
event: prompt
conditions:
  - field: user_prompt
    operator: contains
    pattern: deploy to production
```